Nadia handles credit control at an accounting firm. One client, a dog-grooming business that bills through Square, says cash is tight and asks which customers are late and how late they are.

The Numbers Game – Square plugin lets Nadia put that question to Claude. For chasing what is owed, it shows the client's Square invoices by days past due, which tells her how long each unpaid bill has been outstanding beyond its due date. It also shows customers, invoices and subscriptions on request. If one name stands out among the overdue invoices, she can go on to ask for that customer, for particular invoices, or for the groomer's subscriptions, all drawn from the client's Square account.